# Writing the request-and-result cycle for computer use in Python

At the center of every integration with Claude's computer use tool is the agent loop: Claude requests tool actions, the application runs them, and the results return to Claude. These steps build a simplified one with the Anthropic Python SDK and `computer_toolset_20260801`, which needs no beta header.

**1. Create the client and declare the toolset.**

```python
client = anthropic.Anthropic()
TOOLS = [{"type": "computer_toolset_20260801"}]
```

**2. Supply a helper.** `process_tool_calls(response)` is application code. It runs the computer use calls in order and returns their `tool_result` blocks.

**3. Write the loop.**

```python
def sampling_loop(model, messages, max_iterations=10):
    for _ in range(max_iterations):
        response = client.messages.create(
            model=model,
            max_tokens=4096,
            messages=messages,
            tools=TOOLS,
        )
        messages.append({"role": "assistant", "content": response.content})

        tool_results = process_tool_calls(response)
        if not tool_results:
            return messages

        messages.append({"role": "user", "content": tool_results})

    return messages
```

Each pass calls the API, records Claude's response in the history, and runs the requested actions. All results travel back in one `user` message.

**4. Know the two exits.** The first `return` fires when there are no results to send, which happens when Claude requested no tools and the task is complete. The second fires when `max_iterations` (10 by default) runs out. That limit guards against an infinite loop and the unexpected API costs it could cause.

**5. Extend dispatch before adding tools.** `TOOLS` holds only the computer use toolset, and the helper answers only that toolset's member calls, such as `screenshot` or `left_click`. Since a turn with no answered calls counts as finished, `tool_use` blocks from a bash or text editor tool have to be dispatched in the same pass.